**I canceled the KMS key deletion, so why is my EFS bucket still failing?**

*A teammate scheduled deletion of the key for our customer-owned S3 bucket. I canceled it and expected everything to come back.*

Canceling is only the first of two steps, because AWS leaves the key disabled afterward. For a customer-owned Amazon S3 bucket used with Enterprise Frontier Safeguards (EFS, in beta), do this:

1. Cancel the deletion before the chosen waiting period ends. That period is 7 to 30 days.
2. Enable the key.

You've done the time-critical part, so enable the key now. Had the waiting period run out, AWS KMS would have deleted the key, and nobody could read what it encrypted.